`data_refreshed_at` is a top-level field of the Claude API's beta Get Cost By Dimension response (`GET /v1/organizations/analytics/cost`). It is the RFC 3339 timestamp of the export the response was served from. If no export yet covers any part of the requested range, it is null and `data` is empty. Data beyond this timestamp is incomplete, so setting `ending_at` to it or earlier gives stable results. Refreshes typically happen every 4 hours. Values can be revised until about 7 days after the end of the calendar month the usage falls in; October 1 figures can change until about November 7.